# Judgment and Paper: The Economics Behind DXC's Use of Claude in Insurance

Anthropic's customer case study on DXC Technology describes a company that runs core systems for the global insurance industry. Its 1,100 customers include carriers, brokers and third-party administrators. They run billions of policies on DXC's platforms, which touch between five and seven trillion dollars in annual premiums.

Bill Pieroni, DXC's Global AI, Strategy & Growth Executive, reduced the industry to two decisions. Underwriting settles whether to take a risk and at what price. Claims settles what to pay and when. In his account the pair drives 100% of the value the industry creates. He estimated that 70% of these decisions rest on human judgment rather than structured rules, and he described the volume this way: "For an average carrier, millions of these decisions are made in less than an hour."

Documents are the raw material of that judgment. Submissions and claims come in by email, fax, paper and phone, and they require manual rekeying or optical character recognition (OCR). The industry holds four exabytes of data, and Pieroni estimated that less than 15% of it is usable. Before Claude, interpreting those documents consumed at least 40 to 50% of expert time in claims operations.

Delay has a price. According to the case study, a claim that takes longer to settle costs more, even after adjusting for the type of claim. Customers leave a carrier for only two reasons, it says: a mishandled claim, or a price increase of more than 10% in a year. Property and casualty carriers run 1% margins over the long term, and the case study calls neither outcome affordable for them.